**Division of labor when an async tool call is cut short**

Async tools, a Claude Messages API feature that needs no beta header of its own, let an application answer a slow call with a `tool_result` whose `status` is `"running"` and deliver the outcome later. When the application quits partway, for instance because the user cancelled or the process is shutting down, three parties are involved.

*The API* demands nothing. It never requires a running call to end, and it learns a call's state only from the conversation that it is sent.

*Claude* sees the call's latest result. If the conversation is sent again and that result still says `running`, Claude might wait for an outcome that nobody will deliver.

*The application* therefore ends the call, unless it can still send the real outcome. Ending has two halves. One half is a `failed` result in `messages`, which informs Claude that the call is over. The other half is halting the job in your own code, since the result has no effect on a build or test process that is still executing.

The `failed` result doesn't always need a request. For a conversation that you have stopped working on, saving it in `messages` is sufficient, and it takes effect whenever the conversation is next sent. For a conversation that continues, it travels in the next request.

Anthropic's example Python loop, based on the tutorial "Build an async tool loop", does both halves in a `finally` block. However the loop stops, including after a failed request or an error during a wait, that block adds unsent final results to `messages`, stops the work of every running call, and records a `failed` result for each one.